A nightly reconciliation job at a crossword-construction startup adds up `input_tokens` and `output_tokens` for every Claude API call. On days when chats were condensed, those calls contribute nothing to the total, although summaries clearly came back.

The job is reading the wrong level. For on-demand compaction, the beta feature (header `compact-2026-09-04`) in which Claude summarizes a conversation on request, the counts appear in `usage.iterations`, inside an entry whose `type` is `"compaction"`. An example response from `claude-opus-5-6` reports:

```json
"usage": {
  "input_tokens": 0,
  "output_tokens": 0,
  "iterations": [{ "type": "compaction", "input_tokens": 144, "output_tokens": 276 }]
}
```

Here the summarization call took 144 input tokens and produced 276 output tokens, while both top-level figures are 0. To capture these calls, the job needs to look inside `iterations` and read the counts from the compaction entry.